Fragmented or siloed data will make it hard for a company to unlock sophisticated AI use cases. At some organizations, the main thing holding back AI adoption may be the costly work of modernizing data and the investment needed to surface contextual information. Both claims are made in the 2026 State of AI Agents Report, which describes context as the real bottleneck in its discussion of Anthropic's 2025 Economic Index.